Helping the Australian public understand online safety issues, learn how to prevent risks, know how to deal with harms and find the best pathways to support is the task of a government regulator. The Claude Help Center article on Anthropic's Digital Industry Standard (DIS Standard) compliance attributes this awareness-raising work to the eSafety Commissioner.